A stylesheet-repair bot on Claude Haiku 4.5 must stay cheap and still get good plans. Its developer fears that inviting shorter advice will just multiply the requests for it.

In Anthropic's testing of the advisor tool (`advisor_20260301`, a Messages API beta in which an executor consults a stronger advisor model), this user-message line did increase consults, yet each was shorter and total cost fell:

```text
(Advisor: please keep your guidance under 80 words. I need a focused starting point, not a comprehensive plan.)
```

The strongest cost-versus-quality tradeoff comes from pairing it with timing guidance: Anthropic's suggested coding-task system prompt, or the alternative Haiku block, which tells the executor to call the advisor before substantive work. That block suits mostly coding workloads. A close variant cost roughly 4 percentage points of accuracy on a browse-comprehension benchmark.